When a business owner tells Claude "automate this for me" or "I want this to happen every Monday," they are describing repetitive work they wish ran by itself. The same holds for "I do this every week," "turn this into a workflow" and "build me an agent," and an owner who simply describes a routine, never mentioning automation, qualifies too. In Anthropic's Small Business plugin, all of these are cues for one skill, `build-agent`, whose description names them as the occasions to reach for it.